When Claude bundles, for example, a search, an edit, and a test run into one piece of JavaScript in Claude Code, the individual tool calls are not each reviewed by auto mode's classifier. The JavaScript itself is what gets reviewed. This behavior belongs to Code Mode, an experimental Claude Code feature in which Claude makes tool calls from code, and users of auto mode should take it into account before enabling it.